**LLM gateway for Claude Code cost attribution**

An LLM gateway is a proxy that all Claude Code traffic is routed through and that tracks spend per key. It is one way to attribute costs to individual users on Amazon Bedrock, Google Cloud's Agent Platform, and Microsoft Foundry. Several large enterprises reported using LiteLLM, an open-source tool that tracks spend by key, for this purpose. LiteLLM is unaffiliated with Anthropic and has not been audited for security.